Claude Sonnet 5.6 is on the fallback credit model list for Microsoft Foundry (hosted on Azure). Claude Opus 5.6, despite the matching version number, is not. The Opus models listed there are Claude Opus 5.5 and Claude Opus 5, and Claude Sonnet 5.5 completes the list. Fallback credit is a Messages API beta that lowers the cost of retrying a refused request on another model by redeeming a token that the refusal returns.